**Q: I filled in my tool's inputs in the MCP Inspector. Instructions say "Run Tool", my screen says "Execute Tool". Same thing?**

Yes, it is one button under two names. The MCP Inspector, the browser-based tester included with the Python MCP SDK, labeled it "Run Tool" in version 1 and labels it "Execute Tool" in version 2. Because `mcp dev` now starts version 2, "Execute Tool" is the label you should expect, and instructions that say "Run Tool" were written for the older version. Clicking it executes the selected tool on your MCP server and shows the results, including success status and any data returned.